**Wiring three agents into one session, and what that costs**

A single Claude Managed Agents (beta) session can host a web-reading fetcher and a record-changing writer under a lead, the agent the session runs. The price is that sandbox, files, and vault credentials are common to all three. When that is too little separation, use two sessions, each with its own environment and vault, with your application relaying nothing but fixed fields like an order ID. For the single-session form, the lead lists the other two in `predefined_agents` of its `subagents` (`PredefinedAgents` and `Subagents` in C# and Go, `predefinedAgents` in Java and PHP).